A key deployed to a device's Claude Code managed settings may be ignored by some Code sessions in Claude Desktop on third-party (3P). By default, most keys on the device are skipped when the session receives server-managed settings, or `code` settings from a Claude apps gateway. The remedy is to put the key in those server-managed or gateway settings as well, provided the guide being followed doesn't exclude them. An administrator doing so should expect a wider reach, since Claude Code in the terminal and elsewhere outside Claude Desktop is also subject to those settings.